**A 400 error when archiving an `idle` session**

An archive request that fails with a 400 error on an `idle` Claude Managed Agents session can be caused by a workflow run that has not ended. The failure is not guaranteed: the same request might go through and end the open run. For a predictable result in the Managed Agents beta, make sure the runs are over first, then confirm `idle`, then archive. Runs can be left to end, or the agent can be asked to stop them through a `user.message` event.